**I unpacked the self-hosted Claude Managed Agents archive, but the server container can't start its binaries. My shell has a locked-down umask. Related?**

Very likely. A umask, the setting that removes permission bits from newly created files, matters during extraction. When it's stricter than `022`, the binaries lose their execute permission for other users, and the server container can't start them. Set the umask to `022` and extract the archive again:

```bash
umask 022
tar -xzf <archive>.tar.gz && cd <archive>/compose
```

Replace `<archive>` with your archive's name, without the `.tar.gz` suffix. The second line is also the normal way to unpack the release: it leaves you in the `compose` directory, where you create `.env` and run the Docker Compose commands.